**Q: Are custom Skills for Claude limited to a page of instructions, or can one hold serious calculation code?**

A custom skill can be a multi-file package with complex calculations inside. Custom skills are expertise packages that you create to teach Claude your organization's workflows and domain knowledge. The Claude Cookbook notebook "Building custom Skills for Claude" (Python, published October 15, 2025) demonstrates this with its third and most advanced example, the Financial Modeling Suite. That skill is built for valuation and risk analysis, and it bundles several files, including Python code for a discounted cash flow model. The notebook's two earlier examples are a financial ratio calculator and a company brand guidelines skill. For a model of a calculation-heavy skill, the Financial Modeling Suite is the one to study.